**Q: Could someone post a full Java example, imports included, that asks Claude Opus 5.6 a question and returns its summarized reasoning?**

This request uses adaptive thinking, where Claude decides when and how much to think, and opts in to summarized display, since thinking text is empty by default on Claude Opus 4.7+. `MessageCreateParams`, `ThinkingConfigAdaptive` and `ContentBlock` all come from `com.anthropic.models.messages`, the package that matches `client.messages()`. Here `client` is an `AnthropicClient`.

```java
import com.anthropic.models.messages.ContentBlock;
import com.anthropic.models.messages.MessageCreateParams;
import com.anthropic.models.messages.ThinkingConfigAdaptive;

MessageCreateParams params = MessageCreateParams.builder()
    .model("claude-opus-5-6")
    .maxTokens(16000L)
    .thinking(ThinkingConfigAdaptive.builder().display(ThinkingConfigAdaptive.Display.SUMMARIZED).build())
    .addUserMessage("What is 27 * 453?")
    .build();

for (ContentBlock block : client.messages().create(params).content()) {
    block.thinking().ifPresent(t -> System.out.println("[thinking] " + t.thinking()));
    block.text().ifPresent(t -> System.out.println(t.text()));
}
```